A breaking or fundamental change to the MCP specification faces the most steps in the sample decision table for Working Groups: the WG agrees, Core Maintainers approve, and the change gets wider review. An additive spec change drops the wider review but still needs Core Maintainer approval after the WG agrees. Technical design inside the group's scope stops at the WG's own agreement. The Model Context Protocol proposal SEP-2149, created 2025-01-15 and marked Final, calls that agreement "WG consensus" in its example authority table.